After years of shipping phone apps, a developer is packaging his first local tool for Claude, one that organizes photos on a user's disk. He opens the manifest looking for the place to declare "photos folder only," expecting the platform to block everything else, as an app store would.

No such place exists. The build-mcpb skill in Anthropic's mcp-server-dev plugin states that, unlike mobile app stores, MCPB does not enforce permissions. MCPB, the format that bundles a local MCP server with its runtime, has no sandbox. Its `manifest.json` has no `permissions` block, and the server process runs with full user privileges.

So the photo tool is not confined to the photos folder by anything he declares. The skill places security on the developer and calls its `references/local-security.md` file "mandatory reading, not optional." Any limits he wants have to be written into his own code.